A client call or email sometimes sets a deadline, and in that case Claude is instructed to offer `/legal-clinic:deadlines --add`. A second link concerns passing cases between semesters: where relevant, Claude routes to `/legal-clinic:semester-handoff` by way of `--summary`, the one-paragraph condensed read of the log. Both instructions are written into `/client-comms-log`, the client communications skill of Anthropic's legal-clinic plugin for law school clinics (GitHub repository anthropics/claude-for-legal).